# Worked example: predicting prompts in Claude Code's `acceptEdits` mode

Suppose Claude is reorganizing a project in a local Claude Code session set to the `acceptEdits` permission mode. Every path below is inside the working directory, is not a protected path, and involves no critical-path removal.

```bash
mkdir archive
nice cp report.txt archive/report.txt
NO_COLOR=1 mv draft.txt archive/draft.txt
LANG=C touch done.txt
```

The first line runs unprompted. `mkdir` belongs to the auto-approved group along with `touch`, `rm`, `rmdir`, `mv`, `cp`, and `sed`, provided the paths lie in the working directory or `additionalDirectories`.

Lines two and three also run unprompted. A process wrapper (`nice`, `timeout`, `nohup`) or a safe environment variable (`NO_COLOR=1`, `LANG=C`) in front of these commands preserves the approval.

The fourth line can prompt, because `touch` is the exception. It is auto-approved with plain file paths only, so a prefix, an option or a glob can bring up a prompt.

Now assume Claude Code's PowerShell tool is enabled. The mode then extends to `Set-Content`, `Add-Content`, `Clear-Content`, `Remove-Item`, and their common aliases, under the same scope and protected-path rules. `Remove-Item` additionally has its own check.

```powershell
Set-Content .\notes.txt "It's done"
Set-Content .\notes.txt -Value "It's done"
```

The first form prompts although the file is in scope. Its positional argument holds an apostrophe, and Claude Code can't statically validate an argument that reads differently quoted and unquoted. The second form supplies the text through the named parameter `-Value` and avoids the prompt.